Each location counts separately when you give Anthropic access to Claude Opus 5.6 prompts and responses on Claude Models on Google Cloud (Google managed). Enabling this data sharing for `us` takes one request, and enabling it for `global` takes another. In every such request for `claude-opus-5-6`, put `ANTHROPIC` in `publisherModelConfig.dataSharingEnabledProvider`. Put `dataSharingEnabledProvider` in `updateMask` as well, or your other model settings, such as logging, get replaced. The request that carries both fields is `setPublisherModelConfig`.